**Does the tool runner count as "streaming" for the eager input flag? And what happens if I set it on a plain blocking call?**

It counts only when streaming is turned on. For the `eager_input_streaming` default, a Claude API request is streamed in any of three cases: it uses `client.messages.stream(...)`, it passes `stream=True`, or it runs through the tool runner (beta) with streaming on. In those cases, set `eager_input_streaming: true` on each user-defined tool so its arguments arrive as they are generated, unless your client can't handle invalid JSON.

On a non-streaming request the API ignores the field. It does nothing for you there, so don't set it.